### Low output cap plus compaction

*We classify tickets in one long running conversation, and each answer is a few words, so `max_tokens` is tiny. Safe to switch on threshold compaction as is?*

Raise the limit first. On a Messages API request that uses threshold compaction (beta, `compact-2026-01-12` header, `compact_20260112` edit), `max_tokens` caps the summary of the older context as well as the reply. A value sized for a few words leaves no room for a long summary of everything that came before. Anthropic's compaction examples, written for `claude-opus-5-6`, set `max_tokens=16000` to leave that room. Size the parameter with the summary in mind, not just your typical answer.